**tau2-bench retail: what set the cost per task**

tau2-bench retail is a multi-turn agent workload, and in Anthropic's measurements its cost per task followed two quantities: the number of turns in a conversation and the cached prefix that every turn re-reads. Prompt wording did not set it. In the first search with the Claude API skill's `hillclimb` command, from Claude Opus 5 to Claude Sonnet 5, savings came from lower effort and the model switch, and the usage data confirmed each lever's mechanism.